Anthropic's `single-agent-loop` skill, from the single-agent-loop-kit repository, sets out which tasks to rerun after an unclear eval result. Two kinds are picked: each task whose score changed in a single rep (one repeated run), and each task the change should not touch whose route through the agents changed. The skill calls four more reps of each a reasonable start. This command gives the size of each side of the rerun:

```text
estimate.py <flow dir> <variant> --only <ids> --reps 4
```

The flow dir is the folder holding one subfolder per variant.